Owen builds internal tools for a furniture wholesaler and has been asked to generate product descriptions with Claude. He is about to write his first request and wants to know what he must decide before sending anything.

A Claude API call goes through the SDK's `messages.create` function and specifies three things. `model` names which Claude model handles the request. `max_tokens` is a cap on how long the response can be. `messages` is the list of messages, each with a role and content. In the Anthropic TypeScript SDK, Owen's request looks like this:

```typescript
import Anthropic from "@anthropic-ai/sdk";

const client = new Anthropic();

const msg = await client.messages.create({
  model: "claude-sonnet-5",
  max_tokens: 2048,
  messages: [{
    role: "user",
    content: "Write a short description of an oak dining table.",
  }],
});
```

Here `claude-sonnet-5` handles the request, and the reply is capped at 2048 tokens.